How many parts are suspect is rarely just the one that somebody found. Three inputs set the number on a nonconformance report (NCR): work order quantity, lot and production window. The reasoning starts at the suspected mechanism, moves outward, and is written down along with its assumption. Incomplete traceability makes the scope wider, with the reason given, and shrinking it for a better-looking figure is forbidden. Claude gets this scoping method from `ncr-writeup`, a skill in Anthropic's Claude for Manufacturing plugin.